A local news site wants an agent that works through a story's background on its own, and its only developer is tired of patching a home-built loop that keeps such jobs running. The newsroom's Claude traffic goes through Microsoft Foundry today, and it also has an AWS account.

Managed Agents is the Claude Platform offering to look at, but it is not supported on Foundry, nor on Google Cloud Vertex AI. It is in beta on the first-party Claude API, Claude Platform on AWS and Amazon Bedrock.

The two AWS choices are not equal. On Bedrock, Managed Agents uses a different SDK client and has fewer features, so the developer should check https://platform.claude.com/docs/en/managed-agents/amazon-bedrock.md before writing code for it. Claude Platform on AWS is operated by Anthropic with same-day parity with the Claude API, which makes it the closer match to the first-party version.